# A checklist of Doctolib's practices for rolling out Claude Code

Anthropic's case study of Doctolib, the European healthcare platform, records how Claude Code was set up across the company's engineering organization. The practices below are the ones it describes.

- **Pilot before a full rollout.** Doctolib began with 30 engineers and afterward extended Claude Code to the entire development team.
- **Make onboarding self-service.** An engineer gets started in under five minutes, working from VS Code, JetBrains or the command line.
- **Share the configuration.** The platform team maintains one repository of prompts, custom commands and subagents, and every engineer pulls it during setup.
- **Revisit the defaults.** The team looks again at its default configuration when new models arrive. In the view of Staff Engineer Nicolas Klarman, the Opus plan mode "currently brings the best setup possible between quality of results and cost optimization."
- **Automate recurring work.** A scheduled job refreshes technical documentation with every code change, and Claude reviews run automatically on Doctolib's main infrastructure repository. These workflows had been running for more than a year, and the company's remote coding agents build on them.
- **Use the tool for migrations.** Early in its adoption, Doctolib replaced all of its legacy visual regression testing infrastructure with the help of Claude Code. Klarman said the migration took "hours, not weeks."

The case study also reports how far adoption had spread at the time it was written. Of Doctolib's roughly 900 tech and product staff, about 90% used Claude every day, and no other AI tool was used more in Doctolib engineering than Claude Code.